So that a one-word "yes" has an unmistakable meaning, the request to save a portfolio sits at the very end of its message, after any other open question, such as whether to proxy or exclude a position that wouldn't resolve. It is held back until the listing of saved portfolios and the security search have returned, and the turn ends on it; the save, analytics and document follow the advisor's answer. When the advisor must also choose among saved portfolios, the option to save a new one takes the request's place. The `/pre-meeting` skill of Anthropic's Claude for Financial Advisors plugin prescribes this order.